**Q: My agent loop on the Claude API keeps the tool calls and discards everything else from Claude's responses. With thinking turned on, can it carry on that way?**

A: Don't assume it can. In a tool loop that uses Claude's thinking, there are specific thinking-related blocks to send back to the API, and a loop that discards everything except tool calls would drop them. Check your loop against the documented rules on which blocks to return. Where thinking appears in the loop follows documented rules too, so base your parsing on those instead of guessing at positions. Anthropic's reference on thinking with tool use covers both the blocks to send back and where thinking appears, and the thinking blocks reference explains how to send blocks back.